**`claudeCode.enableNewConversationShortcut` and `claudeCode.enableReopenClosedSessionShortcut`**

These two Claude Code VS Code extension settings each control one keyboard shortcut, and their defaults differ. `claudeCode.enableNewConversationShortcut` defaults to `false`, and turning it on enables Cmd/Ctrl+N for starting a new conversation. `claudeCode.enableReopenClosedSessionShortcut` defaults to `true`, which makes Cmd/Ctrl+Shift+T reopen the Claude session tab that was closed most recently.